An engineering manager, Adaeze, is writing up an incident in which Anthropic traces stopped arriving for her team. She needs to establish whether someone switched the export off or whether it was shut off automatically.

The `anthropic_telemetry_destination` data source in Anthropic's Terraform provider answers that. When an OpenTelemetry destination is disabled, its read-only `state.disabled.reason` attribute says whether a caller or the API disabled it and, when the API did, why. The attribute has four nested options:

- `caller`
- `invalid_address`
- `redirect`
- `sustained_failure`

```hcl
output "why_disabled" {
  value = data.anthropic_telemetry_destination.main.state.disabled.reason
}
```

If the API disabled the destination, Terraform won't turn it back on, because Terraform does not change `state`. Adaeze's team can enable it again in the Console or through the API.